On a factory floor, technicians ask an assistant about machine service history that it fetches from an MCP server. The server's access token is renewed during long shifts. The developer has two doubts about follow-up turns: whether the server details can be left out, and whether a fresh token will break the conversation.

In a message thread, the Messages API beta (header `message-threads-2026-08-12`) that keeps a conversation server-side, the answer to both is no. The API stores neither MCP server URLs nor tokens, so `mcp_servers` belongs on every request that uses it, continue requests included. This differs from `system` and `tools`, which appear only on the create request.

Each server's authorization token may change from one request to the next, so renewal is safe. Everything else in `mcp_servers` is fixed, and changing it returns a 400 `thread_fingerprint_mismatch`. Adding or replacing a server takes a new thread.